**Q: I maintain a plain MCP server with no UI at all. Does MCP Apps mean I have to update it to stay compatible?**

You don't. SEP-1865, the MCP Apps proposal created on 2025-11-21 and now at Final status, defines an optional extension to the core Model Context Protocol, and existing implementations keep working with no changes. MCP Apps lets servers deliver interactive user interfaces to hosts, and it must be explicitly negotiated between client and server through the extension capabilities mechanism. A server that has no interface to offer can leave it alone. The SEP preserves the design as it was accepted, and the current specification is the authority on requirements.